**Sequence trace: from pod start to token refresh in an AKS client for the Claude API**

The steps below follow a Python pod on Azure Kubernetes Service (AKS) that uses Entra Workload Identity and the Anthropic SDK.

1. **The SDK asks for an identity token.** It invokes the function passed as `identity_token_provider=fetch_entra_token_via_federation`. The function is passed without parentheses.
2. **Workload code performs hop one.** It reads the Kubernetes-projected token and redeems it at Microsoft Entra:

```python
def fetch_entra_token_via_federation() -> str:
    federated_token = Path(os.environ["AZURE_FEDERATED_TOKEN_FILE"]).read_text()
    response = requests.post(
        f"https://login.microsoftonline.com/{os.environ['AZURE_TENANT_ID']}/oauth2/v2.0/token",
        data={
            "client_id": os.environ["AZURE_CLIENT_ID"],
            "grant_type": "client_credentials",
            "scope": "api://<APP_ID>/.default",
            "client_assertion_type": "urn:ietf:params:oauth:client-assertion-type:jwt-bearer",
            "client_assertion": federated_token,
        },
        timeout=5,
    )
    response.raise_for_status()
    return response.json()["access_token"]
```

   `<APP_ID>` is the client ID of the app registration that represents the Claude API audience. The Azure Identity library can take over this step.

3. **The SDK performs hop two.** It presents the Entra token at `POST /v1/oauth/token`. The federation issuer, Anthropic's record of the tenant, limits the token's `exp` minus `iat` through `max_jwt_lifetime_seconds`.
4. **An Anthropic access token comes back.** Its lifetime comes from the federation rule's `token_lifetime_seconds`, for example `600`. This setting has no bearing on the Entra token.
5. **The SDK refreshes.** Where the identity token option takes a provider, the SDK calls it again for every refresh. The function above therefore rereads the file and requests an Entra token on each run.

Outside Python, the option in step 1 is named `identityTokenProvider` in TypeScript, `identityProvider` in PHP, `IdentityTokenProvider` in C#, `option.WithFederationTokenProvider()` in Go, `IdentityTokenConfig` in Java, and `.identity_token()` in Rust.